With an environment ID already in hand (these IDs begin with `env_`), a Managed Agents application can fetch exactly that environment, and when no particular ID is known it can list the environments instead. The Claude PHP SDK covers the first case with `$client->beta->environments->retrieve($environment->id)` and the second with `$client->beta->environments->list()`. These are beta calls.

```php
// One known environment
$env = $client->beta->environments->retrieve($environment->id);

// A listing of environments
$environments = $client->beta->environments->list();
```